Devon trains new hires at a literacy nonprofit and is drafting a one-page checklist for working with AI on fundraising tasks. He is stuck on the sequence: should staff set everything up and upload supporter names first, or find out what the house rules allow first?

For a worked example he can turn to Claude Academy's tutorial "Claude for nonprofits in action: AI policy". Its sequence runs like this:

1. A development associate asks Claude before connecting any tools or sharing the donor list.
2. Claude checks the organization's own AI use policy and tells her what it says.
3. She then connects the tools and shares the list with Claude.

The connecting and the sharing come after Claude has reported the policy's content. Devon's checklist can copy that order, with the question at the top and the setup below it.